**Q: Why do spreadsheets and slide decks in particular benefit from Claude's pre-built skills at Box?**

The reasons differ by format. For spreadsheets, the Box Agent, Box's AI agent, analyzes a file using its full structure rather than just text extracted by RAG (retrieval-augmented generation). For slides, Anthropic's Box case study notes that PowerPoint generation depends on judgment that is hard to specify, let alone replicate. Darryl Sladden, Staff Product Manager for AI at Box, put it this way: "PowerPoint files have a lot of taste." He added, "It's really the designer's mind that I always find is most valuable, that it's actually been trained in."